**Planning question: we run workloads on all three big clouds. Where do we link those accounts with Anthropic, and are there constraints I should design around?**

Linking happens in Anthropic's Verification Portal, where an admin links an AWS account, a Google Cloud project, or an Azure subscription. Two constraints affect your plan. First, each account can be linked in only one place at a time, so decide which of your organizations should hold it; moving it later goes through your account team or Anthropic support. Second, an organization can link only up to a maximum number of accounts on each cloud. Once you reach that maximum, the portal says "Account limit reached" for the cloud that you selected, and your account team or Anthropic support is the route to linking more.